Rollback for an enterprise Agent Skill means reverting production to the last known-good version. The trigger is a newly deployed version failing its evaluations in production, and the revert should happen immediately. The plan has one prerequisite: the team must maintain the previous version as a fallback, so that a working release is available to return to when the new one fails.